On a wedding photo-sharing site, a failed Claude login renders an error message right on the callback route, and the one-time code stays visible in the guest's address bar. Sign in with Claude (a Beta Service) expects something else: if `state` or `iss` is missing or doesn't match, the app stops and redirects to an error page, so that the code isn't left in the address bar.

Every callback gets three checks in a fixed order. First comes `state`, the random value stored in the browser's session when the sign-in began. Next comes `iss`, the issuer. The `error` parameter is last. In Python, `stored` holds the session's values and `params` holds the query parameters:

```python
import secrets

if not secrets.compare_digest(
    params.get("state", "").encode(), stored["state"].encode()
):
    raise ValueError("state does not match")  # redirect to your error page
if params.get("iss") != "https://identity.anthropic.com/users":
    raise ValueError("iss does not match")  # redirect to your error page
if "error" in params:
    raise PermissionError(params["error"])
```